**Q: Does the Zoom plugin's end-to-end provisioning example always poll for activation before it books the meeting?**

A: It polls only when needed. `provisionUserWithMeeting`, the complete chained example in the Zoom plugin's "User and Meeting Creation Chain" use case (Anthropic's knowledge-work-plugins repository), first gets an access token. It then creates a Licensed user (type 2) with the `autoCreate` action, which activates the account immediately. The polling helper `waitForUserActivation` runs only if the returned status is not `active`:

```javascript
if (user.status !== 'active') {
  console.log('Waiting for user activation...');
  await waitForUserActivation(user.id, accessToken);
}
```

After that check it creates the meeting for the new user. The example demonstrates skill chaining, using the zoom-rest-api skill first for users and then for meetings.